Measurable savings without customer-facing risk are the reason to begin retail AI work in the back office, according to Anthropic. Demand forecasting, vendor management, compliance documentation and inventory optimization draw less attention than consumer-facing AI, yet such operational workflows often pay back fastest. Starting there also lets an organization gain capability and win executive support ahead of more visible applications. This case for "unglamorous" use cases appears in the pilot step of Anthropic's Enterprise AI Transformation Guide for Retail.